Suppose the upgrade fails and the team has to go back: will the old servers reconnect through the pooler they just abandoned? That worry belongs to an engineer at a bike-sharing operator, who is taking self-hosted Claude Managed Agents on Kubernetes off PgBouncer's transaction mode ahead of release 0.20.0.

A direct connection means pointing the servers' connection string at the database itself instead of at PgBouncer, the connection pooler. On Kubernetes the setting is `database.url`. The engineer first allows 58 connections per server (29 on Docker Compose) in the database and any pool. Next, she edits the string in both releases' files, old and new, so that a rollback connects directly too. She then applies the change only to the release that is running now.

Requests can fail while the switch happens, so she chooses a quiet hour.